**Our agent printed a bearer token, but the secret was vaulted. Is the vault leaking?**

*Claude Managed Agents. The client secret is an `environment_variable` vault credential, and a script in the sandbox trades it for an access token. That token showed up in plain text.*

The vault behaved as designed. The sandbox holds only an opaque placeholder for your secret, and Anthropic swaps in the real value as the request leaves. Substitution is outbound only, and responses come back unredacted. An OAuth client-credentials grant, or any other exchange of a secret for a session token, therefore delivers a readable token to the sandbox. Run the exchange in your own application and store the token it produces in the vault.